**Seeing another Slack channel's routines in Claude Tag**

*"Typed `@Claude !scheduled` plus a channel name. Rejected. Why?"*

Most likely the name went through as plain text. Claude Tag's `!scheduled` command can list the routines (Claude's standing, recurring jobs) of a different channel, but it needs either a real channel mention or the channel's ID after the command:

```text
@Claude !scheduled #other-channel
```

A name you simply type out isn't accepted by itself. Start typing the channel, then choose it from Slack's autocomplete list so that Slack turns it into an actual mention before you send. If you have the channel ID handy, putting that after `!scheduled` works too.